**Q: Somebody said Claude Code can decide on its own which model a subagent runs on, and can even pick an earlier subagent back up. Is that real?**

Yes, both abilities were added in Claude Code 2.0.28. With that release, Claude could choose to resume subagents, and it could dynamically choose the model used by its subagents. In both cases Anthropic's changelog describes the choice as Claude's to make.

Version 2.0.28 also introduced a new subagent named Plan, for plan mode. It joined the Explore subagent, which Claude Code 2.0.17 had introduced for searching through a codebase efficiently to save context.